# Setup checklist: a Python agent on Claude Platform on AWS

This checklist prepares a Python Claude Agent SDK project that authenticates through Claude Platform on AWS.

- [ ] **Install uv.** It is a fast Python package manager, and it handles virtual environments automatically, so there is no separate step to create or activate one.
- [ ] **Create the project and add the SDK.**

```bash
uv init
uv add claude-agent-sdk
```

- [ ] **Select Claude Platform on AWS.** Set `CLAUDE_CODE_USE_ANTHROPIC_AWS=1` in the environment.
- [ ] **Identify the workspace.** Set `ANTHROPIC_AWS_WORKSPACE_ID` too, since this provider requires both variables.
- [ ] **Configure AWS credentials.** The two variables are set first, and the AWS credentials complete the setup.

On macOS or Linux the variables look like this, with a placeholder for the workspace ID:

```bash
export CLAUDE_CODE_USE_ANTHROPIC_AWS=1
export ANTHROPIC_AWS_WORKSPACE_ID=your-workspace-id
```

- [ ] **Confirm that you picked the intended AWS service.** Amazon Bedrock is a separate provider option. It also takes AWS credentials, but its switch is `CLAUDE_CODE_USE_BEDROCK=1`.

**If the team uses a different cloud**

The SDK supports two further third-party API providers. For Microsoft Foundry, set `CLAUDE_CODE_USE_FOUNDRY=1` and configure Azure credentials. For Google Cloud's Agent Platform, set `CLAUDE_CODE_USE_VERTEX=1` and configure Google Cloud credentials. The uv steps above stay the same, and only the provider variables and credentials change.